An AI governance counsel now holds a draft policy full of flagged choices, and the board has asked for something short. What comes next? The policy-starter skill, from the ai-governance-legal plugin in Anthropic's claude-for-legal repository, closes every draft with the decision tree from the team's practice profile. Two of its most common next steps fit here. The first is tuning the draft: the user walks through the `[review]` flags, which mark choices left open, and resolves them with the attorney, and the skill then re-runs with those decisions baked in. The second is a stakeholder summary, a one-page version for the board or executive committee that explains what the policy does and doesn't do.